**shift+tab on Windows and Web Search on Vertex in Claude Code 2.0.31**

shift+tab became the mode-switching shortcut for the Windows native installation of Claude Code in version 2.0.31, released on October 31, 2025. It replaced alt+m, the shortcut used before. Web Search was the subject of a second change in that release: Claude Code added support for it on Vertex, limited to supported models.